A fallback path that points at Claude Opus 5 can be repointed at Claude Fable 5.2 without learning a new request style, since Messages API calls and tool use follow shared patterns across the two models. The same is true for main traffic. The migration begins by swapping the model string, shown here as a Python assignment:

```python
model = "claude-fable-5-2"  # previously "claude-opus-5"
```

After that swap, review the behavior differences, including always-on thinking and the 30-day data retention requirement of Claude Fable 5.2.